An onboarding email rendered correctly into Brazilian Portuguese may still fall short with its readers, because getting a message across often takes awareness of culture and region in addition to translated words. A developer prompting Claude for that email should keep the audience's setting in mind, and can also raise quality by applying Anthropic's general prompt engineering guidance. On Claude Platform this multilingual best practice is called considering cultural context.